A 400 error about a `thinking`, effort or task budget value that a backup model can't take points to the earlier of the Claude API's two server-side fallback betas. The remedy is to write the full field on the `fallbacks` entry. Sending `null` won't help, as this beta reads it as not set. Include everything you need in the entry's `output_config`, since it overwrites the request's object instead of merging as `server-side-fallback-2026-07-01` does. The header with these rules is `server-side-fallback-2026-06-01`.